`client.messages().create(params).await?` sends a Messages API request to Claude in the Anthropic Rust SDK and yields the response. The `params` value comes from `MessageCreateParams::builder()`, given the `claude-opus-5-6` model as `Model::ClaudeOpus5_6`, a max tokens value and the messages. `MessageParam::user` makes the user turn. Afterwards `message.text()` provides the reply text, so no loop over content blocks is written.

```rust
let question = MessageParam::user("Why do leaves change color in autumn?");
let params = MessageCreateParams::builder()
    .model(Model::ClaudeOpus5_6)
    .max_tokens(1000)
    .messages([question])
    .build();
let message = client.messages().create(params).await?;

println!("{}", message.text());
```